"Confirm Event/State Handling" is step 4 in the Zoom plugin's Web Component View runbook, part of Anthropic's knowledge-work-plugins repository. It gives three instructions for a Zoom Meeting SDK app. Meeting/session state changes should be correlated with participant identity and role. Reconnect and waiting-room transitions should be handled explicitly. Callback, promise and event handlers should be kept idempotent, meaning that a repeated run has no additional effect, so that duplicate actions are avoided.